# Porting Notes: Workflow Run Fields in the C# SDK

These notes are for moving a progress display for Claude Managed Agents (beta) from raw JSON to the C# SDK. The display follows workflow runs, the background executions of programs that an agent writes to run many agents, and their phases, the named stages of a run.

| JSON field | C# name |
| --- | --- |
| `workflow_run_id` | `WorkflowRunID` |
| `workflow_run_phase_id` | `WorkflowRunPhaseID` |
| `phase_started_id` | `PhaseStartedID` |
| `name`, `description` | `Name`, `Description` |
| `phases`, `id`, `result` | `Phases`, `ID`, `Result` |

The Go SDK uses the same names.

**Identifying the run.** `WorkflowRunID` (`wrun_…`) is on every `workflow_run.*` event. It is `null` in C# (`""` in Go) solely on a `workflow_run.error` for which no run was created. A thread is part of a run when its `session.thread_created` event had that ID.

**Handling `workflow_run.created`.** Mark the run open, show `Name`, and keep `Phases`. That list is never missing, though it can hold zero entries, and each entry has `ID`, `Name` and `Description`. Expect `Description` to be `null` (`""` in Go) whenever the workflow gave none. The model writes these names and descriptions, so they can echo words from your request. The server can also assign a run's `Name`.

**Labeling phases.** Neither `workflow_run.phase_started` nor `workflow_run.phase_ended` carries the phase's name. Find it by matching `WorkflowRunPhaseID` against the `ID` values in the stored `Phases`. Pair an end with its start through `PhaseStartedID`, which holds the `ID` of the start event.

**Staying defensive.** Phases run singly, in list order, and at most once each, yet the API doesn't guarantee this. The port must cope with two or more open phases, with a phase absent from `Phases`, and with a listed phase that never starts, even when the run completes.